**Q: My `can_use_tool` callback in the Python Agent SDK rejects every request to leave the sandbox, yet a `curl` command ran unsandboxed and my callback never logged it. How?**

The callback doesn't see every such request. With `allowUnsandboxedCommands` enabled, the model can set `dangerouslyDisableSandbox: True` in the tool input to ask for a command to run outside the sandbox. Claude Code evaluates permissions for these requests, and some of them skip your `can_use_tool` handler. One example matches your symptom: Claude Code skips the handler when an allow rule like `Bash(curl *)` approves the command.

Look for an allow rule that matches the command. Commands running with `dangerouslyDisableSandbox: True` have full system access, so an allow rule that approves one lets it run that way without your handler's check.